**Decision Guide: Applying for a Job Through the ZipRecruiter Plugin for Claude**

The ZipRecruiter plugin, listed in the Claude marketplace on claude.com, lets people search ZipRecruiter jobs, including remote, part time and full time jobs near them, and apply without leaving Claude. How an application proceeds depends on four questions.

**Do you have a ZipRecruiter account?**
If you do, sign in. If you do not, create one. The plugin's listing places this step at the point where you have found a job you like, and from there you apply right in the chat.

**Are your resume and contact info on your ZipRecruiter profile?**
When they are, Claude can use them for the application. Otherwise, you can add them in the conversation.

**Does the job have screening questions?**
Claude walks you through any screening questions that the job includes.

**Is the job hosted on a company's website?**
This is the exception to applying in the chat. For a job hosted on a company's website, you finish applying on that company's site.

| Situation | What happens |
|---|---|
| No ZipRecruiter account | You create one before applying |
| Resume and contact info on your profile | Claude can use them |
| Resume and contact info not on your profile | You can add them in the conversation |
| Job hosted on a company's website | You finish applying on their site |